The Intuit TurboTax plugin for Claude, which estimates tax refunds and connects users with live tax experts according to its marketplace listing, comes with a legal notice. By connecting it, a user agrees to the Intuit TurboTax Terms of Service and acknowledges Intuit's Global Privacy Statement. The Terms of Service are linked at https://www.intuit.com/legal/terms/en-us/turbotax/online-license/ and the privacy statement at https://www.intuit.com/privacy/statement/.